Call order on a Java client builder does not decide which Claude API credential is used in SDK v3. The one set through `apiKey`, `authToken` or `configurationProvider` is the only one, and neither environment variables nor on-disk profiles add to it. Java SDK v2 gave no such guarantee: a discovered key or token might accompany the explicit credential or take its place. The method whose behavior changed for API version `2026-10-21` is `fromEnv()`.